**How to Rehearse a Board Meeting the Way Section Did**

In August 2023, Section's CEO Greg Shove and COO Taylor Malmsheimer tested whether AI could help them prepare for a board meeting. Section is an AI workforce transformation company, and Anthropic's customer case study records the steps they took.

1. **Upload the board materials.** Shove and Malmsheimer gave theirs to several AI platforms.
2. **Assign a role.** They asked each platform to role-play as a board member.
3. **Request questions and feedback.** Each platform was to produce what a board member might raise.
4. **Check the predictions afterward.** Following the meeting, they compared their notes with Claude's output. By Malmsheimer's account, Claude had identified 92% of the feedback that the board brought up. The figure describes that one meeting, and the case study does not name the Claude model involved.

**What Section took from it.** Malmsheimer said that most use cases shared internally before then came from the operations team and were of the "automated this process that took me forever" kind. The rehearsal showed the leaders that AI could be a strategic thought partner, one that helps in developing IP (intellectual property), in thinking and in preparation. Malmsheimer also described a personal benefit as a relatively new executive: "It's valuable to feel more prepared and confident going into those conversations."

**How the practice continued.** Section's leadership team uses Claude to get feedback on new initiatives and strategic plans, while its education team develops the framework and flow of bootcamp lecture decks with Claude. The company works with multiple AI models, yet consistently turns to Claude for the thought-partner role.